**Can a personal Claude account stay open alongside an Enterprise workspace?**

Keeping a personal Claude account on a work email while also joining the company's Enterprise workspace isn't possible once the admin has claimed that email domain. The user either moves existing data into the workspace or leaves it behind, and whichever path is taken is permanent: there is no way to return moved data to a personal account or to reverse a fresh start. In Claude, the moving path is labeled "Bring what you can" (unavailable when the organization has HIPAA readiness or customer-managed encryption keys on), and the other is "Start fresh."